A veterinary clinic's booking system passes pet owners' messages to Claude and expects three values back: the pet's name, the reason for the visit and whether it is urgent. One morning the reply leaves out the urgency value, and the scheduling step that reads it crashes.

Any code that parses Claude's answer has this weak point, because one missing field can break the step that comes next. Structured outputs on Claude Platform address it by making Claude's responses follow a specific schema, a formal description of the fields and their types. With a supported model such as `claude-opus-5-6`, the developer sends the schema in `output_config.format` and lists all three fields as required:

```json
"output_config": {
  "format": {
    "type": "json_schema",
    "schema": {
      "type": "object",
      "properties": {
        "pet_name": {"type": "string"},
        "reason": {"type": "string"},
        "urgent": {"type": "boolean"}
      },
      "required": ["pet_name", "reason", "urgent"],
      "additionalProperties": false
    }
  }
}
```

In rare cases a response might still not match the schema.